Inside a bike-shop parts advisor sits a hand-kept list of Claude models that are "allowed" to reuse the long compatibility guide between requests. Each time the shop tries another model, someone has to check whether it belongs on the list.

For active models the list does no work. Prompt caching, which lets the Messages API resume from an already processed prompt prefix, is supported on all active Claude models, in both of its forms. Automatic caching uses one `cache_control` field at the top level of the request. Explicit cache breakpoints put `cache_control` on individual content blocks.

The differences that remain lie elsewhere. Cache read prices vary by model. And Amazon Bedrock (`bedrock-runtime`) returns a 400 error for a top-level `cache_control` field, so requests sent there need explicit breakpoints whichever active model they call.